# Design note: what Claude Code's prompt history holds, and for how long

Pressing `Up` in the Claude Code prompt input draws on two kinds of stored text with different lifetimes: prompts you submitted and drafts you cleared.

**Submitted prompts outlast the session.** Claude Code records the prompts you type, and Up-arrow recall is not limited to the current session. It reaches back into past sessions of the same project. Consecutive duplicates collapse: send `run the tests` twice in a row and history gains one entry, so stepping back takes you to the previous prompt that differs.

**`/clear` reorders recall without emptying it.** The command starts a new session. From then on, the new session's prompts come first in recall and those from earlier sessions follow. The conversation you left is preserved, and you can resume it.

**Pasted content travels with its prompt.** When a recalled prompt included pasted text, resubmitting it sends the whole pasted content once more. The exception is content that has since been cleaned up. In that case Claude Code avoids sending the literal string `[Pasted text #N]`.

**Cleared drafts are short-lived.** A draft wiped with `Ctrl+C` was never submitted, yet on Claude Code v2.1.292 or later you can still step back to it with `Up` after sending a message or command. This store has limits:

- It holds only the ten most recent cleared drafts.
- It belongs to the current session.
- It keeps each draft's pasted text and images.
- It is discarded on exit.

A prompt sent yesterday in the same project is therefore within reach of `Up`, while a draft cleared before yesterday's exit is gone.